**Q: Under what conditions does naming a profile make `ant` requests error out? I'm writing a troubleshooting runbook for our Claude API tooling.**

These rules hold for the latest version of `ant`, when no key or token is piped to the command.

With the `--profile` flag, API requests fail in two cases. One is that the named profile doesn't exist. The other is that the profile is signed out and holds no federation settings.

With the `ANTHROPIC_PROFILE` environment variable, a nonexistent profile also makes requests fail, with one exception: they don't fail for that reason if `ANTHROPIC_API_KEY` or `ANTHROPIC_AUTH_TOKEN` is set, since those variables take precedence over it. The flag gets no such exception, because `--profile` ignores both variables. For the runbook, `ant profile list` shows which profiles exist.